For a service that authenticates with fixed HTTP headers, a Claude Tag Bundle can store between 1 and 16 of them, and they override any same-named headers the session sends. Write each value in full, including a scheme if there is one, as in `Bearer sk_...`. Names may be up to 128 bytes and values up to 8,192 bytes, and no response shows the values. This is `auth.type: "bearer"` in the beta Create Bundle Credential endpoint of the Claude API.

```json
"auth": {
  "type": "bearer",
  "headers": [{"name": "X-Api-Key", "value": "example-key"}]
}
```